**The Python update call for a new agent model**

The `update` method on `client.beta.agents` moves a Claude Managed Agents (beta) agent to another model from the Python SDK. It takes the retrieved agent's `id` and `version`, plus a `model` object. Here the target is Claude Opus 5.6 with medium effort and inference pinned to `"us"`; change or drop those two settings to suit your own choices.

```python
updated_agent = client.beta.agents.update(
    agent.id,
    version=agent.version,
    model={
        "id": "claude-opus-5-6",
        "effort": "medium",
        "inference_geo": "us",
    },
)

print(updated_agent.model)
```

Printing `updated_agent.model` shows the value that the updated agent holds.